**Does a new `user` message mean the user said yes?**

*My Claude API loop has a simple rule: if Claude asks permission and a `user` message follows, the next risky call is allowed. Does that survive adding async tools?*

It breaks. Once Claude has ended its turn, your application can send a `user` message holding nothing but late results, which are async tool results delivered after their calls. No person wrote that message, so it can't count as approval of a risky call in Claude's next response.

Imagine Claude asks whether to deploy and ends its turn, then a build result lands and you deliver it. Your rule would let the deploy through with nobody having agreed. Gate the call on your own approval records, filled by the approver.